"Remote tiles not updating" is the heading that the Zoom plugin's Android troubleshooting guide for the Zoom Video SDK gives to the case where the on-screen tiles for remote participants fail to refresh. The guide belongs to the partner-built Zoom plugin in Anthropic's knowledge-work-plugins repository. Its first check is to validate the order in which event listeners are registered. Its second reads: "Drive tile updates from participant/media events, not static snapshots."